A florist is ordering vases from a supplier she has never used, and she is nervous that software might pay them or file the cost under the wrong account. The `restock` skill in Anthropic's Small Business plugin holds to the coding-approval gate of `ap-processor`, the companion skill that assigns the spend its account, class and job. Nothing is written to the ledger until she says yes, and nothing lands as a bill or as a payment. If a code is uncertain on a new vendor like this one, `ap-processor` asks rather than guessing; the skill's reason is that "One question now beats a miscoded year." No money moves in `restock` at all. Paying for the vases once they arrive is done with a different command, `/pay-the-bills`.